# Code review: an MCP Inspector launch script

The submitted shell script starts the MCP Inspector web client:

```bash
export HOST=0.0.0.0
export DANGEROUSLY_OMIT_AUTH=true
export NODE_TLS_REJECT_UNAUTHORIZED=0
export MCP_INSPECTOR_SECRET_KEY=password
export MCP_INSPECTOR_SECRET_KEY_FILE=/run/secrets/inspector_key
export MCP_INSPECTOR_PERSIST_TOKENS=none
mcp-inspector
```

**`HOST` and `DANGEROUSLY_OMIT_AUTH`: blocking.** A wildcard such as `0.0.0.0` or `::` can be bound only with the `DANGEROUSLY_BIND_ALL_INTERFACES` opt-in. Adding that opt-in here is forbidden, because `true` (like `1`) turns off the `/api/*` token check, and the two variables must never be combined. The backend spawns processes and holds OAuth tokens, so whoever reaches it controls it. Dropping both lines restores the token check and the default bind of `127.0.0.1`, with the UI on `CLIENT_PORT` `6274`.

**`NODE_TLS_REJECT_UNAUTHORIZED=0`: replace.** Verification is lost on every TLS connection, OAuth servers among them, which is acceptable only in local development. Use `NODE_EXTRA_CA_CERTS`, a PEM file that Node reads at startup and trusts alongside its bundled CAs.

**Both key variables: an error.** They supply the passphrase that encrypts the file secret store, and setting the key file together with a non-blank `MCP_INSPECTOR_SECRET_KEY` fails. A direct passphrase should also be generated and high in entropy. Keep the preferred `MCP_INSPECTOR_SECRET_KEY_FILE`, whose trailing line breaks are stripped. The store refuses to read or write if that file is missing, unreadable or empty.

**`MCP_INSPECTOR_PERSIST_TOKENS=none`: confirm the intent.** It forces re-authorization on every run, and client secrets are persisted anyway. The alternatives are `access` (no refresh tokens) and the default, `all`.

```bash
export NODE_EXTRA_CA_CERTS=./local-ca.pem
export MCP_INSPECTOR_SECRET_KEY_FILE=/run/secrets/inspector_key
export MCP_INSPECTOR_PERSIST_TOKENS=none
mcp-inspector
```